**Describing several tool calls in one tool input**

To pack multiple calls into a single Claude API tool input, each call needs two pieces of information: which tool to run and what to pass it. A Claude Cookbook recipe from March 5, 2025 stored these as the required strings `name` and `arguments`, with one object per call inside a required array called `invocations`. An input with that shape, written in Python, looks like this:

```python
{
    "invocations": [
        {"name": "get_weather", "arguments": '{"location": "San Francisco, CA"}'},
        {"name": "get_time", "arguments": '{"location": "San Francisco, CA"}'},
    ]
}
```

The tool whose `input_schema` accepts this carries the description "Invoke multiple other tool calls simultaneously" and is named `batch_tool`.